A 400 error on a Claude API request that names two models can come from an invalid pairing. The model configured on the tool has to be >= the model set at the top level of the request, as with `claude-opus-5-6` advising `claude-sonnet-5-6`. The top-level model is known as the executor, the tool's model as the advisor, and the constraint belongs to the beta advisor tool.